**Q: Why can't I see today's Claude spend so far?**

The legacy Usage and Cost API, which serves Claude Console organizations, returns a time bucket (an aggregation interval) only once that bucket has ended. The interval still in progress is omitted: the current UTC minute for `1m` buckets, the current UTC hour for `1h`, and the current UTC day for `1d`.

Cost data from `/v1/organizations/cost_report` exists only at daily granularity, so today's costs appear after the UTC day is over. Even then, the most recent day can be incomplete. The boundaries follow UTC, not your local time zone. For a look at activity within the day, `/v1/organizations/usage_report/messages` offers finished minute and hour buckets of token usage.